**Digital twins as research participants: the august connector for Claude**

august is a connector that appears in the Claude plugin marketplace with the tagline "Understand your users with august Digital Twins". Its central idea is the digital twin. In august's own description, a twin is built for a company's users and trained on that company's own data, so that it thinks, decides and responds the way each person actually would. Questions that a team has about its users are put to these twins.

The connector supports three ways of doing this, all directly in Claude. A user can interview a twin one-on-one, run a full focus group, or send a survey to a whole segment.

Several of the connector's tools are named for questions and conversations: `ask_question`, `get_interview_transcript` and `list_conversations`. Two more refer to Figma: `ask_question_about_figma` and `get_figma_connection`.

The intended audience is product, marketing and research teams who, in the listing's words, "need user insight at the speed of the work". august names three kinds of job for such teams: pressure-testing messaging, validating a positioning shift, and getting a read on a launch. It says these can be done "in minutes instead of weeks". That comparison of timescales is august's claim about its own product, as is the statement that the twins respond as the real people would.